A car dealership's service assistant learns things during each chat, such as which customer prefers morning appointments, and writes them to a memory store. The developer's cleanup routine deletes the session the moment the chat closes. Now and then, the last preference a customer mentioned is missing on the next visit.

The timing of that delete explains the gaps. In self-hosted Claude Managed Agents, the session's sandbox saves the agent's changes to memory stores, and deleting a session loses whatever changes the sandbox hasn't saved yet. A preference recorded at the end of the chat may still be unsaved when the delete arrives.

The fix is to change the order of the cleanup: archive the session first, which gives the sandbox time to save its memory store changes, and delete it later. On Docker Compose, archiving also leads to removal of the session's `/workspace` volume within about 1 hour, so needed files should be retrieved first.